`builtinToolPolicy` can set a tool to `ask` by its bare name, such as `Bash`. While Claude Desktop is disconnected from an SSH remote session, a call to such a tool waits up to a week and then fails; before Claude Desktop 6.6395.0 the wait is 10 minutes. On a Linux or macOS host, the user gets the approval prompt when Claude Desktop reconnects after device sleep or a dropped SSH link. If the user quits and reopens the app during the wait, the call is refused.